A platform engineer clones Anthropic's GitHub repository anthropics/oncall-kit, opens a playbook about build machines failing, and finds incident numbers that her team never filed. She wonders whether to correct them by hand.

The file, `skills/triage/references/runner-infra.md`, is a worked example of a triage reference for failures in CI runner infrastructure, the machines that execute build jobs. Its content is fictional and set in the kit's made-up "webshop-CI" universe, so IDs such as INC-113 describe no real outage. It exists to show the structure. The real version comes from the Mine phase of `oncall-setup`, which drafts it from her team's own incident history. If her on-call rotation doesn't have this failure class at all, the file's header says to delete it.